A router function in a gardening chat app branches on the top-level `type` of each incoming payload, and its author wonders what a "user was restricted" notification from Anthropic would look like there.

Branching on that field would tell it nothing. In an organization webhook event (beta on the Claude API, header `webhooks-2026-10-07`), the top-level `type` is `event`, and the event name is in `data.type`:

```json
{
  "type": "event",
  "id": "whe_4f2a9c1e7b3d5a8f0e6c2b9d1a7f3e5c",
  "created_at": "2026-10-15T17:02:41Z",
  "data": {
    "type": "user_profile.enforcement_action_opened",
    "id": "uprof_011CZkZCu8hGbp5mYRQgUmz9",
    "enforcement_action_id": "enac_011CZkZEq4TnWb7xLfRgPm2v",
    "organization_id": "org_011CZkZBj9RsYd3wNcHvKq6t"
  }
}
```

`data.id` is the user profile's ID, and `data.enforcement_action_id`, which starts with `enac_`, is the ID of the enforcement action (a restriction or ban). The payload holds IDs only. Delivery of user profile events isn't live and Anthropic doesn't send them, so this sample is what the router can be built against.